**Q: Which Claude Tag source types carry an ID, and what's the field for each?**

In the beta Claude Tag API (Claude Enterprise only), a source names the level that supplies a setting's value. Four types identify a specific object:

* `slack_channel` means the channel, identified by `slack_channel_id`.
* `slack_workspace` means the workspace or settings stored on its Enterprise Grid, identified by `slack_workspace_id`.
* `slack_parent_channel` means the parent of a code channel (a channel started from another one), and it also uses `slack_channel_id`.
* `slack_grid_channel` means the same channel under another Grid workspace. Its field is `slack`, which holds Slack's own `workspace_id` and `channel_id`.

Because two types share `slack_channel_id`, read `type` to tell them apart.